An accountant's assistant has two tabs open, a supplier portal and a spreadsheet app, and the developer behind it wants to be sure that text goes into the right one. The assistant runs on the browser toolset of the Claude Messages API.

The `type` and `wait` actions each accept an optional `tab_id`, a string naming the tab to act on. When it is omitted, the action defaults to the active tab. The `scroll` and `javascript_exec` actions accept an optional `tab_id` as well.

So a `type` input without the field goes to whichever tab is active:

```json
{"text": "Invoice 4471"}
```

To aim at a particular tab, the input adds the field, here built in Python from a variable holding that tab's identifier:

```python
type_input = {"text": "Invoice 4471", "tab_id": portal_tab}
```